**Q: On Claude Sonnet 5.5, I'm restarting a message thread with a revised tool list. I stripped the `thinking` blocks but kept `redacted_thinking`. Is that enough? What do I lose?**

Remove both kinds. When a new Messages API message thread (beta) starts with different `system` or `tools`, Claude Sonnet 5.5 treats the existing `thinking` and `redacted_thinking` blocks as invalid, and the create request can return a 400. The same holds for Claude Opus 5.6, Claude Opus 5.5, Claude Sonnet 5.6, Claude Haiku 5.5, Claude Fable 5.2, Claude Fable 5.1, Claude Mythos 5.2 and Claude Mythos 5.1. Leaving every block of either type out of the conversation you send avoids that error.

The cost is that the model answers without its earlier reasoning. The rest of the conversation that you send is still there for it to use.